`my-zoom-chatbot` is the example project in the chatbot setup guide of the Zoom plugin, a partner-built Claude plugin in anthropics/knowledge-work-plugins. It is initialized with `npm init -y`, and its dependencies come from `npm install express dotenv node-fetch`. The code is split into a server file, one webhook route and three utility files, with configuration files at the top level.

```
my-zoom-chatbot/
├── .env
├── .env.example
├── package.json
├── server.js
├── routes/
│   └── webhook.js
└── utils/
    ├── auth.js
    ├── chatbot.js
    └── validation.js
```